**`result.embeddings` in Voyage AI's Python library**

`result.embeddings` is the list of vectors on the object that `embed()` returns in the `voyageai` Python package. It holds one vector for each string you passed in.

```python
import voyageai

vo = voyageai.Client()
texts = ["How to reset a password", "How to change a username"]

result = vo.embed(texts, model="voyage-4", input_type="document")
print(result.embeddings[0])
print(result.embeddings[1])
```

Here `texts` is a list of two strings, so the result has two vectors. With the model `voyage-4`, each one contains 1024 floating-point numbers by default. The client reads its key from `VOYAGE_API_KEY`.